**Connected apps and custom connectors after a Claude Enterprise domain claim**

Connected-app authorizations are revoked when a personal Claude account moves into a Claude Enterprise organization through a domain claim, the step that brings accounts on the company's email domain into the organization. The member reconnects each app from the new organization account and re-adds any custom connectors there. Both actions are subject to the organization's policy. The revocation applies whether the member brings conversations and projects along or starts fresh.